Legal Data Hunter is a plugin listed in the Claude marketplace. Its listing says that it connects Claude to 23M+ legal documents drawn from 160+ jurisdictions, and that all of this material is reached through one MCP server. The figures are the listing's own, and the page summarizes the plugin with the line "Search 23M+ legal docs in 160+ jurisdictions."